**How many examples can I include once my Claude prompt is cached?**

*My habit has always been one or two examples per prompt. Is that still the sensible ceiling with the Claude API?*

It doesn't have to be. Many developers include just an example or two, but prompt caching makes detailed instruction sets practical. The feature reuses a previously processed prompt prefix, cutting processing time and cost for content that repeats. You can share extensive lists of instructions, procedures and examples to shape the responses, and including 20+ diverse examples of high-quality answers can give even better performance.

Put the instructions and examples at the start of the prompt, keep them unchanged across requests, and opt in through `cache_control` in the Messages API.